Code that makes ordinary Messages API calls to Claude can run against Amazon Bedrock, while code that calls certain neighboring APIs cannot. A job written for the Message Batches API has no matching endpoint, and the same holds for scripts that use the Usage and Cost, Compliance, Admin, or Models APIs. All five are unsupported on `bedrock-mantle`, the endpoint through which Claude in Amazon Bedrock serves the Messages API.